A named cost bar is a specific cost threshold that a cleaned prompt must come in under, registered before a prompt-cleanup round in a cost-reduction search for a Claude app. It serves as the round's falsifier. If the cleaned prompt fails to get below the bar, the prompt lever (prompt editing as a way to cut cost) counts as exhausted for that app. The lever is then closed with a recorded finding, which heads off further edit rounds that cannot pay off.